Compared with the Compliance API, claude.ai's audit log export covers much less ground. Its lookback window is capped. Its only output is a CSV download. It does not reach chat content, files, or projects. The export gives owners and primary owners a file of organization events, while the Compliance API offers programmatic access to the Activity Feed and, for Claude Enterprise organizations, to claude.ai content. Standardize on the Compliance API when the need is ongoing and programmatic.